A 413 from creating a Claude Managed Agents session with seed events means the request body exceeded 32 MB. A 400 can point to one of these problems: a second `user.define_outcome` event, an outcome event missing its `rubric`, or over 100 file-sourced `document` blocks. That block count is taken over all events together, not per event. Each check concerns a create request carrying `initial_events`.